**`CLAUDE_CODE_HOST_SCHEDULED_RUN`: declaring a scheduled run (TypeScript Agent SDK)**

`CLAUDE_CODE_HOST_SCHEDULED_RUN` is the environment variable that lets an application declare its own scheduled runs in the TypeScript Agent SDK, v0.3.280 or later. Start the session with it set to `1` in the `env` option. Then send the run's `SDKUserMessage` with the `origin` below and without `isSynthetic`. Claude Code then frames the turn to the model as a scheduled task rather than live input from the user. The declaration is ignored if the process environment also carries `CLAUDECODE` or `CLAUDE_CODE_CHILD_SESSION`.

```typescript
origin: { kind: "task-notification", subkind: "scheduled-trigger", fireReason: "scheduled" }
```